Pricing a subscription tier for a bedtime-story generator, a solo developer builds a cost sheet with one column. A friend points out that the figure depends on where the model is allowed to run.

Claude Platform on AWS, the Anthropic-operated Claude API billed through AWS Marketplace, has two inference geographies, meaning the places where the model processes a request:

- **US:** inference stays within US data centers, and a 1.1x pricing multiplier applies.
- **Global:** inference can route to any Anthropic-operated data center worldwide, at standard pricing.

Work that costs $100 under Global costs $110 under US. The choice is made per request with `inference_geo` (for example `inference_geo="us"`), which Claude 4.6 and later models support; earlier models return a 400 error. With the parameter omitted and no workspace default configured, the request uses `global`, so the standard-price column applies.